An interior-design chat assistant sends the same style guide and product catalog with every message, and customers sometimes leave to measure a room before replying. The first lever to try on the Claude API is prompt caching, which serves that repeated prefix as cache reads. It costs no quality and runs faster; Anthropic's tests showed cost falling by a factor of 4.8 to 7.2 on a research agent and by 83% to 86% on a small triage agent. The second lever is the cache duration. When 1 turn in 10 followed a pause, the 5-minute default cost 54% more than the 1-hour duration; at 1 in 20, the two cost about the same. The developer counts the gaps between requests before choosing, since 1-hour cache writes bill at 2x the input price against 1.25x for 5-minute writes.